Two colleagues maintaining a PHP museum audio-guide backend disagree about setup. One assumes they must write glue code telling the Anthropic library how to send web requests. The other wants to know which HTTP package to pick, since exhibit descriptions from Claude should later appear piece by piece.

No glue code is needed. The Anthropic PHP SDK does its HTTP through PSR-18, the PHP standard interface for HTTP clients, and it finds whichever PSR-18 client is installed on its own. As for the choice, Guzzle is the recommended one: the SDK sets Guzzle up for streaming without any extra configuration from the developer. Installing both packages together settles the matter:

```bash
composer require "anthropic-ai/sdk" "guzzlehttp/guzzle:^7"
```

After that, a plain `new Client()` discovers Guzzle automatically.